Whether approvals and policy denials take effect in a worker built with the official SDK depends on the SDK version, for production workers on a self-hosted Claude Managed Agents server. On an older version, nothing is held back, and every tool call runs upon arrival. To get a worker that pauses for approval where a call requires it and that refuses to run policy-denied calls, build the SDK worker on the latest version of the SDK.